Wen is a network administrator preparing to test a locked-down machine that will run Claude Code sessions. The test wants three addresses, and she isn't sure where to find each one.

The test is `egress-check.sh`, the egress check script for self-hosted runners behind the self-hosted Agent Proxy, which is in public beta. It tries these addresses to see what the runner egress rule blocks:

```bash
API_IP='<api-ip>'
DNS_IP='<resolver-ip>'
UPSTREAM='<internal-upstream-ip> 443'
```

`API_IP` is the Anthropic API's address, and Wen looks it up on another machine. `DNS_IP` is the cluster's DNS service, or the upstream resolver for a VM. `UPSTREAM` is the IPv4 address and port of an internal host that her sessions call, separated by a space. The script accepts only IPv4 addresses in all three values, so a host name makes it exit with status 2.